**Troubleshooting: cache reads fell after adding context management on Claude Sonnet 5**

**Symptom.** A long-running agent on the Claude API uses prompt caching. After you add context editing (clearing tokens once the prompt passes a set size) or a prune (rewriting oversized search results), the usage fields show a smaller share of prompt tokens read from the cache.

**Is this expected?** Anthropic saw the same drop in its long issue-triage runs on Claude Sonnet 5. With caching and input trimming but no context lever, 95% of prompt tokens were cache reads. The share was 85% with the prune and also 85% with context editing. Within the prune runs, it was 89% on the first request after a task boundary and 81% on the other requests.

**Does a lower share mean a higher bill?** The share alone doesn't tell you. Against a baseline of $1.09 USD a run, the prune came out 39% cheaper while context editing, at the same 85% share, came out 4% more expensive. Compaction, the third lever tested, saved 32%.

**What to check.**
1. Price the whole run in dollars from the responses' usage fields, as Anthropic did. Its measurement used Claude Sonnet 5's list prices: $2.50 USD per million tokens for cache writes and $0.20 USD for cache reads. Other models price cache reads differently.
2. Set your thresholds beside the tested ones. On the long job, context editing began past 50,000 prompt tokens and cleared at least 40,000, and compaction triggered at 80,000 input tokens. On the shorter 20-issue job, the matching numbers were 20,000, 2,000 and 50,000. Context editing retained the three most recent tool uses in both cases.